The brand-review skill, part of the marketing plugin in Anthropic's knowledge-work-plugins repository on GitHub, includes a terminology management checklist for product and feature names. The checklist has five items: the official capitalization for product names, when to use the full product name versus shorthand, whether to use "the" before product names, how to handle versioning in copy, and when trademark and registration symbols are required and when they should be omitted.